The tunnel check, part of responding to a compromised Claude Enterprise MCP tunnel, compares what should be on a tunnel with what is actually there. The engineer who runs the tunnel stack compiles the certificate authorities (CAs) that belong and hands that list to an Owner (Owner or Primary Owner). The Owner then holds the list against **Certificates** on the tunnel's page and goes through each token, looking for any item that nobody can account for.